A research engineer named Tobias runs long unattended Claude Code sessions that clean up simulation scripts. He wonders whether a session told to wait out busy periods would also retry endlessly after his credits ran dry.

Claude Code's retry watchdog, turned on by setting `CLAUDE_CODE_RETRY_WATCHDOG` to `1`, keeps retrying `429` and `529` capacity errors past the normal retry count in `CLAUDE_CODE_MAX_RETRIES`. Exhausted usage credits are an exception. From v2.1.239, Claude Code stops retrying a request outside fast mode when the response is an out-of-credits `429` that carries neither of these headers:

```text
anthropic-ratelimit-unified-overage-status
anthropic-ratelimit-unified-representative-claim
```

Tobias can confirm that his installation is new enough for this rule by running `claude --version` and checking for v2.1.239 or later.